`agentpolicy stop`, in the openshell-policy reference for Claude Managed Agents on NVIDIA OpenShell, first records the stop in its ledger and then acts on each running sandbox the stop covers, in three ordered steps:

1. `UpdateConfig`, which hot-reloads, replaces the sandbox's network rules with none.
2. `StopSandbox` stops the sandbox, ending the worker and its tools.
3. The session is sent `user.interrupt`, using the operator's API credential.

An interrupt alone is not a stop, which explains why it comes last. In the project's testing, the OpenShell supervisor picked up the empty policy about eight seconds after the update.